**Right spans, still inflated: what else overcounts Claude tokens?**

*I already filter to `anthropic.model_request`, `anthropic.compaction` and `anthropic.session.outcome_evaluation`. Numbers are still high. What's left to check?*

Two things. First, look for prompt cache attributes in your sum. On Claude's OpenTelemetry spans, `gen_ai.usage.input_tokens` already contains the tokens read from the prompt cache and the tokens written to it, so adding the cache attributes counts those tokens a second time. Remove them from the formula.

Second, look for repeated spans. The same span can reach your observability platform more than once, for example after a retried delivery. If your platform doesn't remove duplicates itself, identify each span by its trace ID together with its span ID and count that pair once.